# Decision guide: leave `allowedEgressHosts` unset or set it to `[]`

You administer Claude Desktop on third-party (3P) and want shell commands in Code sessions to reach no host. The egress allowlist, `allowedEgressHosts`, can be unset or empty (`[]`), and the two can act differently. The right choice depends on how the configuration arrives on the device.

**The configuration comes from the Enterprise Admin Console, a bootstrap server, or a managed source such as an MDM profile.** Leaving the key unset is enough to turn on Claude Code's sandbox. Where the sandbox runs, the shell commands inside it reach no host. Users see the **Local sandbox** and **Strict sandbox mode** toggles under **Settings > Code** switched on and locked. Add a host to `allowedEgressHosts` when commands need to reach it.

**The local configuration file is the device's only configuration.** This case includes a file that a script copies to the device. An unset key doesn't turn on the sandbox by itself, and Claude Desktop puts no limit on the hosts that shell commands reach unless `blockReadsOutsideWorkingDirectories` is `true`. MDM enrollment of the device makes no difference, because Claude Desktop itself needs a managed source. Write the empty list in the file:

```json
"allowedEgressHosts": []
```

Before Claude Desktop 19.28495.0, use `coworkEgressAllowedHosts`, since earlier versions ignore the newer name.

**Users must not be able to change the setting.** The person using the device can edit the local file, so deliver the configuration from a managed source.

**The sandbox doesn't run on the device, as on Windows.** Neither an unset key nor an empty list limits shell commands there.